`SDKSessionInfo` is the object that `list_sessions()` returns for each session in the Python Claude Agent SDK (v0.1.51 or later). It carries what a row in a session picker needs: a display summary, last-modified timestamp, git branch, working directory, and any custom title or tag that has been set.

```python
from claude_agent_sdk import list_sessions

for s in list_sessions(directory=DEMO_DIR):
    print(s.summary, s.last_modified, s.git_branch or "-", s.tag or "-")
```

`DEMO_DIR` is the project directory whose sessions are listed.